**If the engineer who set up our recurring agent job loses access, the schedule stops at the next run, right?**

It doesn't. With Claude Managed Agents on Claude Models on Google Cloud (Anthropic managed), that recurring job is a scheduled deployment, a beta feature. Access is checked when the deployment is created. The deployment doesn't check its creator's access again on each scheduled run, so revoking the engineer's Google Cloud access leaves it running.

Stopping it takes action on the deployment itself: pause it, update it or archive it. Whenever you remove a user or rotate a service account, look through the deployments that identity created and decide which ones to stop.